A satisfaction score from 1 to 5 can be logged while working with the Salesforce Development plugin in Claude Code, and it is kept as local usage telemetry. According to the plugin's marketplace listing, the model never dispatches the command that records this rating; a person has to invoke it manually. The command in question is `/feedback`.